A dental lab wants an agent to copy order details from an email client into a little-known milling-machine program and then update a tracking window. In trials with a one-line instruction, the agent sometimes takes steps nobody asked for.

This matches a known limitation of the computer use tool (`computer_toolset_20260801`), which offers Claude 17 member tools such as `screenshot`, `left_click`, `type` and `zoom`. Claude might make mistakes or hallucinate when selecting among tools, and it might take unexpected actions to solve a problem. Reliability can also be lower with niche applications, or when several applications are involved at once. The lab's workflow has both traits.

The remedy for complex tasks is careful prompting. In place of "process the order," the developer can write out which application to use at each step, what to enter there, and where the job ends.